To ask Claude about a file uploaded through the Files API, Rust code puts the file reference and the question into the same user message. The reference is a block built from the file's ID and converted with `.into()`, and the question is a text block. With the Anthropic Rust SDK, the two are passed together as one array to `MessageParam::user`.

```rust
let file = client.files().upload(upload).await?;
let question = MessageParam::user([DocumentBlockParam::from_file_id(&file.id).into(), ContentBlockParam::text("Summarize this report.")]);
```